**Can an environment variable credential on a self-hosted Claude Managed Agents server point at any host I like?**

Only at hosts that the server already permits. The credential's `networking` must be of type `limited`, and every entry in its `allowed_hosts` has to appear in the server's `egress.allowed_hostnames` setting, the list of hosts that the egress gateway connects to. For a credential that lists `api.github.com`, the server's list needs `api.github.com` too. Breaking either condition earns a `400` error that names the field.

Spelling depends on the SDK language. C# and Go write `Networking` and `AllowedHosts`, while Java and PHP write `allowedHosts`. The server's list takes exact public hostnames and no wildcards.